**Annotated output: four lines from `prefix_diff.py`**

A travel-booking agent on Claude Fable 5.1 replays `thinking` blocks through the Claude API. Preserved thinking requires the conversation before each block to stay unchanged, and `prefix_diff.py` prints what differed between requests. The formats below came up in different conversations.

```
tools: X description changed at char N
```
The tool names match, but the text does not, so this is `tool_schema_changed`. The fare tool's description embedded today's date. A refreshed token, a live listing or a version number would do the same. The team freezes each definition for the conversation. For a real change of wording, the `inline-tools-2026-09-15` beta allows an appended `tool_addition` holding the new definition. Outside that beta, only a new tool name can offer the changed text.

```
tools: X added
```
This shares the kind `tools_changed` with the line above, yet it is `tool_set_changed`: a tool joined after the first request, because the listing was fetched on every request.

```
messages[0] (user) content[j] changed at char N
```
Here the opening user message held a context header rebuilt from live state. The pattern is `first_message_rewritten`, with kind `blocks_modified` or `blocks_removed`, and `system` often appears in `sections`. Moving text out of that message counts too. The header is now written once, and changes arrive as an appended message describing the delta. A file or stored memory that the user wouldn't expect Claude to trust is the exception and goes only in a `tool_result` block.

```
messages[i..j] replaced by 1 message(s)
```
The agent's summary-plus-tail compaction produced this. The API's diagnosis header may call it `compaction_summary`, `tail_kept`, or `unknown` with `kind=blocks_replaced`, according to how much was removed. The team groups such reports by kind (`blocks_removed` or `blocks_replaced`) and attribution line, and does not rely on the pattern word.